Marisol manages operations for a chain of three bakeries and belongs to more than a dozen group chats. Last week a supplier posted in one of them that a flour delivery would slip by two days. Nobody mentioned her by name, so she saw it too late. She wants something that notices urgent messages even when they aren't addressed to her.

Claude Duet, Anthropic's proactive agent for work, covers that gap. It follows the connected chats and channels she is in and flags what is time-sensitive, even when she wasn't tagged. Being tagged isn't required, but the channel has to be connected and she has to be in it. To set this up, Marisol would download the Claude Duet app for iOS, Android, or Mac, or open claude.ai/duet on the web, and connect the tools she uses for work.